**People are complaining that old Office documents with no label get refused since we tightened our Inference hooks rule. We started denying `unreadable`. Connected?**

Yes. `unreadable` in a file frame's `sensitivity_labels.type` means the file can hold a Microsoft Purview label, but Anthropic couldn't read one. Denying it blocks old Office files that have no label. It also blocks encrypted newer Office files and PDFs that need a password or key when they have no readable label, along with files that are unreadable for other reasons, such as damage.

Switching to allow has its own cost: a person can cause `unreadable`, for example by encrypting a file, and get it past your label rule. Inference hooks file checks (beta, Claude Enterprise) leave that choice to your AI security server's policy.